Last round's edit to a Claude-powered crossword-clue generator gained three passing cases. A colleague then ran the very same code twice and saw three cases switch between pass and fail with nothing changed. The team argues about whether the edit did anything.

The Claude API hill-climbing workflow (`/claude-api hillclimb`) has a bucket for this called "variance". It applies when pass/fail flips between identical-code runs are as large as the round-over-round delta, which is the change in score from one round to the next. Three flips against a gain of three meets that test. The meaning is that the current lever, the thing the team has been adjusting, has hit the noise floor. Instead of another content round, the workflow reports the best result so far and offers two ways forward: raise the number of reps (repeat runs of the cases), or change target.